Connecting a Claude Cowork plugin to a REST API calls for an HTTP MCP server, while a hosted service with OAuth calls for SSE and a local server calls for stdio. Besides the server type, Claude needs to learn from the user how authentication will work and which tools to expose. This matching of type to use case appears in Phase 3, Design & Clarifying Questions, of create-cowork-plugin, a skill in Anthropic's knowledge-work-plugins repository.